# Review: a runbook for overnight Claude Code runs

A teammate proposed this runbook for letting Claude Code work on an unfamiliar third-party repository overnight:

```text
1. Clone the repository onto the workstation.
2. In Claude Code, run /sandbox and choose auto-allow mode.
3. Restart Claude Code on the host with --dangerously-skip-permissions.
4. Check the results in the morning.
```

**On step 2.** Auto-allow mode of the sandboxed Bash tool is the right starting point for a different goal, namely cutting permission prompts outside auto mode on your own machine. The tool constrains only shell commands, which makes it insufficient alone for a fully unattended run. Anyone able to choose the commands Claude runs can also get around it, and a malicious repository is one way to do that.

**On step 3.** Permission modes and isolation are separate controls. A permission mode settles whether a tool call runs and whether you are asked first, while isolation limits what the command can access once it is running. This flag removes the asking, apart from the actions that no mode auto-approves, so the boundary is what protects the workstation. As written, file tools, MCP servers, and hooks would sit outside any boundary.

**Requested change.** Run the session inside a container, a VM, or the sandbox runtime (a beta research preview that wraps the whole Claude Code process), as a non-root user on Linux or macOS.

**Remaining risk to record in the runbook.** No approach removes two exposures. With network access, the session can leak data that Claude can read. With write access to the project directory, it can alter the code there.